**There's a Deny with `Principal = { AWS = "*" }` in the trust policy for the EFS transcripts and review roles. What does it block?**

That is `OnlyNamedRolesMayRemove`, from the Amazon S3 Terraform setup file for a customer-held bucket with Enterprise Frontier Safeguards (EFS) on Claude Platform. It controls who may assume the role with the removal source identity, the `sts:SourceIdentity` value under which the role permanently deletes object versions.

```hcl
{
  Sid       = "OnlyNamedRolesMayRemove"
  Effect    = "Deny"
  Principal = { AWS = "*" }
  Action    = "sts:AssumeRole"
  Condition = {
    ArnNotEquals = {
      "aws:PrincipalArn" = each.value.removal_callers
    }
    StringEquals = {
      "sts:SourceIdentity" = each.value.removal_identity
    }
  }
}
```

The Deny applies when the request uses the removal identity and the caller's ARN is not among that role's named removal callers. Each of the two roles has its own `removal_callers` and `removal_identity` values.